A consultant's design for a museum collections assistant lands on a developer's desk. It was drawn up for a different way of reaching Claude, while the museum buys through Google Cloud Marketplace and uses Claude Models on Google Cloud (Anthropic managed). She has to mark which boxes in the diagram can't be built there.

Three of the boxes name features that are unavailable on Claude Models on Google Cloud (Anthropic managed):

* MCP tunnels
* Linked billing (beta)
* Workload authorization grants (beta)

She strikes all three and sends the design back for revision. One similar name needs care: the MCP connector (beta) is a separate feature and is available on this platform, even though MCP tunnels are not. Billing and access for the platform are handled by Google Cloud.